More frequent hand-offs to helper agents can appear after an agent is moved from an older Claude model to a newer one. If the new model is Claude Opus 5, the shift matches a known trait: compared with its predecessors, it is quicker to pass work to subagents, meaning specialized agents reached through tools the developer supplies. Anthropic lists this trait among the reasons to monitor subagent orchestration for overuse, and it offers a damping prompt under "Controlling subagent spawning" for developers who want less delegation.